Every object in `input_examples`, the sample inputs on a Claude API tool definition, needs checking against the tool's `input_schema` (the JSON Schema for its inputs), and that check belongs in application code. The API usually returns a 400 for an invalid example, but not always. One case where it may not check is a schema that uses `pattern`. A definition can therefore be accepted even though one of its examples breaks the schema.